**Keeping task lists to a manageable size in MCP**

A party that runs many tasks should not have to return all of them in one reply. The experimental tasks design for the Model Context Protocol, shipped in the `2025-11-25` specification and recorded historically in SEP-1686 (created 2025-10-20), handles this with cursor-based pagination. Using pagination is a recommendation (SHOULD) for the receiver that runs the tasks. Signalling that further tasks exist is mandatory (MUST), and the signal is a `nextCursor` field in the response. The request being paged is `tasks/list`, which accepts a single optional string parameter named `cursor`.